**`cache_control` position changes are not invalidators**

`cache_control` places a prompt-cache breakpoint on a block of a Claude API request. In multi-turn use it sits on the last content block of the newest turn, so its location shifts with each call:

```json
messages[-1].content[-1].cache_control = {"type": "ephemeral"}
```

A diff of adjacent payloads will flag that shift every time. The shift causes no cache miss, since a block that carried the marker on an earlier request is still a cache hit once the marker has moved on.